**SEP-1330: status and authority**

SEP-1330, titled "Elicitation Enum Schema Improvements and Standards Compliance", is a proposal for the Model Context Protocol (MCP). Its type is Standards Track, its author is chughtapan, and its creation date is 2025-08-11. The proposal has reached Final status. It is kept as a historical record of the design in the form that was accepted, so protocol changes made after finalization do not appear in it. For authoritative requirements, an implementer consults the current MCP specification and its changelog.